Adding a new workspace to your Claude Platform organization is not a reason to create another end-customer record. The ID you already hold for an end customer works through that workspace as it does through the others, unless the workspace has a different user profile attached, an attachment that can't be removed or swapped for another. Ownership explains the behavior: the whole organization, and no single workspace, holds a user profile, so workspaces shouldn't get one created for them.